**Decision guide: which part of "Claude for Marketing Ops and Analytics" fits your need**

Anthropic's on-demand webinar "Claude for Marketing Ops and Analytics" is led by two people from the company's marketing team: Ian Chan (Marketing Operations & Analytics) and Annabel Custer (Campaign Operations). They show workflows that they run each week in Claude Cowork. The cases below match a marketing operations need to the topic that addresses it.

**You have not yet set up Claude Cowork for marketing work.** The webinar explains how to get started, which means setting up Cowork with the connectors and skills your marketing ops workflows need.

**A recurring report takes too long to assemble.** Chan and Custer walk through their rebuild of a weekly metrics report. Anthropic states that the report once required two days and now requires two hours.

**Your campaign work spans several systems.** The speakers present a fully automated campaign intake process. It features a webinar build that completes steps across multiple systems, using tools like Slack, Salesforce, HubSpot and Goldcast.

**You have reports and want colleagues to use them.** The session also teaches how to convert reports into dashboards that can be shared, and into follow-up tasks for the team to act on.